**Q: I came across something called Scholar Sidekick in the Claude marketplace. What does it actually do?**

Scholar Sidekick is an MCP plugin in the Claude marketplace for working with academic references. Given a scholarly identifier such as a DOI or a PMID, it resolves that identifier into structured bibliographic metadata. It then formats citations in 10,000+ CSL styles and exports references to formats such as BibTeX and RIS.

The plugin also runs three checks on an individual citation. One looks for retractions, one reports open-access status, and one verifies that the cited title matches the record found at the cited identifier. The marketplace page has an "Add to Claude" link for adding it.